**One pass of URL-encoding on the meeting UUID is always enough for Zoom's summary endpoint, isn't it?**

No, not always. A meeting UUID that begins with `/` has to be encoded twice before it goes into `GET /v2/meetings/{meetingUUID}/meeting_summary`. The AI Companion Integration guide in the Zoom plugin (Anthropic's knowledge-work-plugins repository) handles this with a check on the first character, double-encoding slash-prefixed UUIDs and encoding every other UUID once:

```javascript
const encodedUUID = meetingUUID.startsWith('/') 
  ? encodeURIComponent(encodeURIComponent(meetingUUID))
  : encodeURIComponent(meetingUUID);
```

The resulting `encodedUUID` is what the example places in the request URL, `https://api.zoom.us/v2/meetings/${encodedUUID}/meeting_summary`.